An upgraded project is the claude.ai project that an upgrade creates from a classic project. It belongs to the new projects experience and has an ID of its own, different from the classic project's ID. The classic project isn't converted in place: the upgrade archives it, so the organization ends up with two projects. For developers who use the beta project tag endpoints, the key limit is that no field links the classic ID to the upgraded project's ID, so one can't be looked up from the other.